**What's CodeLayer?**

CodeLayer is a product from HumanLayer, a startup from Y Combinator's F24 batch. It helps teams run multiple Claude agent sessions in parallel using worktrees (separate working copies of a code repository) and remote cloud workers. Anthropic's article of November 17, 2025 on three YC startups reported that, since the start of Q4 2025, HumanLayer had closed several large pilots across engineering teams of all sizes to deploy these tools and workflows. The article said all of it was built with Claude Code.